Marcus wrote several scripts that Claude Code runs automatically around tool calls. One vets commands beforehand, and another stops a turn from ending until tests pass. He wants to count how often each stepped in.

These scripts are hooks, and the OpenTelemetry event `claude_code.safety_event` gives them two `category` values. `"hook"` marks a hook such as `PreToolUse` or `PermissionRequest`, with detail in `hook_event` (`"pre_tool_use"` for `PreToolUse`) and `reason_code` (such as `"hook:PreToolUse"`). `"hook_review"` means a hook blocked a call's result or the end of a turn. Its `hook_event` is `"post_tool_use"`, `"post_tool_use_failure"`, `"stop"`, or `"subagent_stop"`, and `decision` is `"sent_back"`.

This works only on records from Claude Code v2.1.307 through v2.1.311, where sessions that fetch feature flags stop sending the event at their next refresh. Versions from v2.1.312 never send it, and the `tool_decision` event is the one to use for refused calls.